`starting_date` is a query parameter of Get Chat Project Usage, the Claude API endpoint that reports chat project activity for Claude Enterprise organizations to keys with the `read:analytics` scope. It marks the inclusive start of a date range, given as a UTC date in YYYY-MM-DD format no earlier than 2026-01-01. Setting it enables rollup mode, which returns one row per entity aggregated over the whole range. A request uses either `date` or `starting_date`, not both.

```
GET /v1/organizations/analytics/apps/chat/projects?starting_date=2026-03-01
```